A freelance developer has built a small service that lets AI assistants look up train timetables. It runs on her laptop, and she wants a place to host it and a way to keep watch on it while she works with Claude.

Her service is an MCP server, and the Claude marketplace lists a plugin for this job called Manufact. Its tagline is "Deploy and monitor MCP servers". The plugin lets users deploy, monitor and manage MCP servers and MCP Apps in Manufact, which the listing describes as "the cloud built for MCP". That phrase is the listing's own description of the platform.

To get it, she opens the Manufact page at https://claude.com/marketplace/plugins/manufact and selects "Add to Claude". The plugin's tools include `deploy`, `list_servers` and `get_observability_overview`.